Oneteam's Claude connector has academy and onboarding features for building training on the Oneteam Employee Experience Platform. It lets Claude create academy courses that contain content modules and quiz modules, update modules and screens, and translate a course into other languages. Three of the connector's tools in this area are `create_academy_course`, `update_course_module` and `translate_course`.